**I'm new to account research, and a colleague mentioned the Sumble plugin for Claude. What would it actually tell me about a company?**

According to its Claude marketplace listing, Sumble shows three basic things about an organization: the technologies it uses, the people who work there, and the roles it is hiring for. The listing also says you can look inside your target accounts, meaning the companies you have chosen to pursue. There you can explore team structures, reporting lines (who reports to whom) and active initiatives. These are the listing's own descriptions of the plugin.